If the tester's email address is already registered in your product, the test isn't set up to create a new account through the **Continue with Claude** dialog box (beta). Choose a Claude account whose address is unknown to your product, and a browser with no logged-in session there. Those conditions let a test of sign-up from your connector cover account creation. The run leaves things behind, so end by taking the connector out of Claude, deleting the newly created product account and logging out.